A platform architect looks after several connected code projects whose guides contradict one another, and he wonders whether his docs vendor has plans for that. At the time of Anthropic's case study of Mintlify, a developer documentation platform that uses Claude, two efforts were described as looking ahead. Mintlify was building multi-repository documentation orchestration, meant to maintain consistency across related codebases, which matches the architect's problem. It was also exploring proactive documentation intelligence, meant to identify gaps before they became support issues. The two were at different stages: one was being built and the other explored, and neither was described as released. What Mintlify already ran then included an agent that monitored code repositories and generated pull requests when docs drifted from code.